**Question from a support thread: "Why does my Go log show a year-1 expiry date?"**

*Asked:* My Go tool uploads text to the Claude Files API and prints `meta.ExpiresAt`. The output is a date in year 1. Has my file already expired?

*Answered:* No. The metadata that `client.Files.Upload` returns has `ExpiresAt` typed as `time.Time`, and the Claude API Go SDK leaves it at the zero value when the file has no expiry. Go prints the zero `time.Time` as a date in year 1. Test for that case before formatting the value:

```go
f, err := os.Open("./upload_me.txt")
if err != nil {
    log.Fatal(err)
}
defer f.Close()

meta, err := client.Files.Upload(ctx, anthropic.FileUploadParams{
    File: anthropic.File(f, "upload_me.txt", "text/plain"),
})
if err != nil {
    log.Fatal(err)
}
if meta.ExpiresAt.IsZero() {
    fmt.Println(meta.ID, "has no expiry")
} else {
    fmt.Println(meta.ID, "expires at", meta.ExpiresAt)
}
```

This upload leaves `ExpiresInSeconds` unset, so the first branch runs. The file remains usable, and `meta.ID` is the `file_id` to reference in later message requests.

*Asked:* I didn't add a beta header. Is that a mistake?

*Answered:* That is the correct form now that the Files API is out of beta. Calling `client.Files` without a beta header needs Go SDK 1.65.0 or later, so confirm the version in your build.

*Asked:* What if I do want a real date there?

*Answered:* Set `ExpiresInSeconds` on the upload itself, such as `anthropic.Int(86400)` for one day. It cannot be changed after the file is uploaded, and it is not a guaranteed-deletion control.